**From a folder of captures to a measured result**

With recorded conversations from a preserved-thinking model such as Claude Haiku 5.5 saved one per file in `captures/`, the goal picks the flags. To check that the files are valid without contacting the Claude API, use `--dry-run`. To find breaks (thinking blocks invalidated by history edits) for free, use `--yes --count-tokens --mode error`. To read the rejection wording, use `--yes --mode error`. For a paid replay in which mismatched blocks are dropped, run the Python script `drop_block_probe.py` like this:

```text
python3 shared/preserved-thinking-migration/drop_block_probe.py captures/ --yes --json probe.json
```